**How does `cma-server-admin` authenticate, and do I always need a port-forward open?**

The admin CLI for self-hosted Claude Managed Agents uses the server API key. Keep it in `ANTHROPIC_API_KEY`, pipe it into the command, and pass `-key-file -`. The `-base-url` flag sets the server's address:

```bash
echo "$ANTHROPIC_API_KEY" | ./cma-server-admin list-keys \
  -base-url http://127.0.0.1:8400 -env env_01595EKxaaTTGwwY3kyXdtbs -key-file -
```

The address `http://127.0.0.1:8400` depends on a port-forward to the server, so leave that running in another terminal. If you reach your server at some other address, give that address to `-base-url` and skip the port-forward. The same flags apply to the other environment key commands, `mint-key` and `revoke-key`.